**Sending a user profile's end customer to the Verification Portal**

To direct the end customer of a user profile to the Verification Portal, a developer working with the Claude API creates a link for that profile. The request uses the POST method and places the profile's ID in the path where `{user_profile_id}` appears, followed by `action_urls`. The beta endpoint that produces this link is named Create Action URL, and its full form is `POST /v1/user_profiles/{user_profile_id}/action_urls`.